**Q: Where do I look up the official name of an MCP server? I assume `claude mcp add` fails if I don't match it exactly.**

There's nothing to look up: you invent the name. In this Claude Code command, `claude-code-docs` is just a label:

```bash
claude mcp add --transport http claude-code-docs https://code.claude.com/docs/mcp
```

Had you typed `docs` in that position, the same Model Context Protocol (MCP) server would work identically. What the name affects is how you see and address the server afterward. Claude Code labels the server's tools in Claude's output with it, and you pass it to commands that refer to the server. If you registered it as `docs`, for instance, you'd remove it with `claude mcp remove docs`.